**Q: With limited time, I'd check contrast and keyboard access first and fix the blockers before anything cosmetic. Does that match what the Design plugin's accessibility-review skill recommends?**

It does. Among its tips, the accessibility-review skill in Anthropic's knowledge-work-plugins repository says "Start with contrast and keyboard", and its reason is that these checks catch the most common and impactful issues. Another tip covers the order of repairs once a WCAG 2.1 AA audit has produced findings. The skill advises prioritizing by impact: "Fix issues that block users first, polish later." Your plan follows both pieces of advice, one on where to begin the audit and one on what to fix first.